**Q: Creating the federation rule for our Linked billing operator service account. What goes in the scope?**

Leave it at the default, `workspace:developer`. The operator service account is the non-human account as which your back end calls the Claude API, and its federation rule is how it authenticates. In Linked billing (beta on Claude Platform), the back end needs `workspace:developer` for three jobs:

* Creating user profiles
* Checking whether a customer is linked
* Unlinking a customer

Don't add `org:admin` to the rule. That scope covers the whole Admin API, and the default scope is the one that these three tasks call for.